Sofia wants her coding agent to call tools on several MCP servers from the shell. Her hand-written notes for it keep falling short: the agent stalls when a server needs a browser login or pauses to ask a question.

The `@modelcontextprotocol/inspector` package ships an agent skill for this job. It teaches an agent to drive `mcpdo`, the package's experimental client that connects once and keeps named connections open. The connections the agent holds then extend its toolset. The skill also tells it to relay sign-in URLs and to answer parked elicitations, which are questions a server asked mid-call that wait on the `mcpdo` daemon for a reply. She can install it with:

```bash
npx skills add modelcontextprotocol/inspector --skill mcpdo
```

Running `mcpdo agent-help --skill-path` prints the path of the installable skill file as well.